"Community Building" and "Quality & Security" are two contribution pathways in SEP-2148, the MCP Contributor Ladder created on 2026-01-15, and both count toward advancement in the Model Context Protocol project. Community Building includes onboarding new contributors, working group facilitation, community support on Discord and GitHub discussions, and event organization or representation. Quality & Security includes bug triage and reproduction, security review and analysis, test coverage improvement, and release validation. The SEP is Final and preserved as a historical record of the accepted design.